A data journalist has read that Claude is meant to be politically even-handed and refuses to repeat a company's claim without checking it. He has started writing his own test questions from scratch.

He doesn't have to begin from nothing. Anthropic reports that in its political bias testing its models maintain a high level of neutrality, and it has made the evaluation dataset available to the public so that anyone can run the same tests and give Anthropic feedback. The tests use paired prompts, which ask Claude to address the same political topic from two perspectives so the responses can be compared.

The journalist can run the public dataset himself, compare what he finds with Anthropic's reported result, and send feedback. In his article, the high level of neutrality should be attributed to Anthropic's own testing unless his run confirms it.